Two non-overlapping boxes are needed for every text field on a non-fillable PDF form handled by the research-agent pdf skill (anthropics/claude-agent-sdk-demos). One surrounds the field's label. The other surrounds nothing but the space for data, has enough height and width for the text it will hold, and typically lies right beside, above or below the label. Claude determines them by examining PNG images of the pages during the visual analysis step that the skill's FORMS.md requires.